Suppose you want Claude Code to show a chart of how full the context is, refreshed after each request, in a pane. Or you might want a new command, or a rule that applies to tool calls. Features of your own like these are added to Claude Code with a mod, which is a plugin whose JavaScript or TypeScript handlers Claude Code calls when events happen.